**My laptop already has a Java runtime installed so I can run apps. That should be enough for the jdtls-lsp plugin, shouldn't it?**

A runtime alone is not enough. The jdtls-lsp plugin, which brings the Eclipse JDT.LS Java language server to Claude Code, requires Java 17 or later, and its README specifies "JDK, not just JRE". The JRE is the Java Runtime Environment and the JDK is the Java Development Kit. Both conditions apply together: the installation must be a JDK, and its version must be 17 or higher. A JRE of any version does not meet the requirement, and neither does a JDK older than 17.